Model supply chain risks, as described in Anthropic's guide "Zero Trust for AI Agents," include poisoned weights and compromised fine-tuning data that introduce backdoors persisting through deployment. According to the guide, Anthropic research demonstrates that injecting just 250 malicious documents can successfully backdoor LLMs ranging from 600 million to 13 billion parameters. The guide also states that these backdoors persist through safety training, including supervised fine-tuning and RLHF (reinforcement learning from human feedback).